API responses of probably 30,000 to 40,000 characters could be pasted directly into Claude, by the estimate of Ben Smith, VP of Engineering at Stairwell. He described those responses as "pretty big" and credited Claude's context window (how much input the model can handle at once), which he called "so much larger." Anthropic's Stairwell case study says the large context window lets the cybersecurity company analyze more data at once.